Before signing off on a launch, an insurance operations manager is asked a simple question by her steering committee: is the claims agent actually ready? The demo went well, but she has no standard to judge it against.

Alexander Bricken's article "Don't let infrastructure slow down your agent build" offers a definition with three conditions. An agent is production-ready when it reaches systems through one governed route, records a transcript of every run, and has quality eval results on realistic business data. Evals, or evaluations, are tests that run tasks through the agent and grade the results.

She can turn the definition into three checks. Do the agent's calls to company systems pass through a single governed route? Is a transcript recorded for every run? Were good eval results obtained on realistic business data? By the article's definition, all three answers need to be yes.